Claude Managed Agents is not eligible for HIPAA, and that status extends to every one of its sub-features. Dreams, the research preview jobs in which Claude reviews past sessions and produces a reorganized memory store, are included and are therefore not HIPAA eligible either. The applicable endpoints for this data handling status are `/v1/agents`, `/v1/sessions` and `/v1/environments`.